**Q: We run a mixed fleet: Windows laptops, Linux workstations, and some Linux boxes reached over SSH. Will the folder and network limits for Code in Claude Desktop on 3P hold for shell commands on all of them?**

They won't hold everywhere. In Claude Desktop on third-party (3P), the folder and network limits reach shell commands in Code sessions through a sandbox, so they depend on where that sandbox runs.

On Windows devices, shell commands run unsandboxed. The same is true on some other machines and configurations, so check where the sandbox runs for each kind of device that you deploy to. Your Linux machines need preparation: on Linux devices and on Linux SSH hosts, there are two packages to check and install for the sandbox.